**Is there a way to find out who a given employee works with most, using Windmill HR in Claude?**

There is. The workforce insights feature of the Windmill HR connector for Claude surfaces each person's top collaborators through organizational network analysis. The connector's tool list includes `ona_collaborators_top_query`, whose name points to that top-collaborators lookup. Workforce insights also lets you query aggregated stats about your workforce. So a People Ops user can ask Claude both for overall figures and for a particular employee's closest collaborators, within the limits of their Windmill role and permissions.